**Reference: Skills, Hooks, Plugins and Managed Settings Across Teams**

Anthropic's article "The path to an AI-native SDLC" assigns distinct jobs to the ways a team configures Claude Code.

**Skills** hold policies. The advice is to write a policy as a skill before enforcing it.

**Hooks** are for rules without exceptions, one hook per such rule. More generally, teams should prompt each step by hand first and automate only the steps that work reliably.

**Their role in the Build stage.** Engineers who must guide and approve each step can handle only a few tasks at once. At the Crawl level, an engineer agrees the approach with Claude before code is written, including files to change and tests to run, and reviews each edit and command. Shared skills and hooks arrive at the Walk level, where Claude, together with a well-maintained CLAUDE.md, builds in auto mode from spec.md, the document covering requirements and design. At the Run level, engineers keep several sessions going at once, each in its own environment within set limits and with a clear definition of done.

**Plugins and managed settings** spread the result. Setups kept on private laptops should move into shared skills, plugins and managed settings so the whole company benefits, and managed settings can install the plugins for everyone.

**Ownership.** Two or three engineers from different teams are suggested as owners of shared plugins, approving content and keeping it current. At minimum, one person should have authority over settings and plugins.

**Limits on variation.** Every team uses the same intent format, review policy and approval gates. Within them, teams choose their way of working and can propose changes to the standard.